# Self-Check Quiz: Thinking Types and `tool_choice` on the Claude API

Claude's tool loops can run under adaptive thinking, extended thinking (deprecated), `"between_tools"`, or `"disabled"`. The `tool_choice` parameter takes `auto`, `none`, `any`, or `tool`, and the last two force a call.

**1. A request pairs extended thinking with `tool_choice` `tool`. What comes back?**
A 400 error. `any` gets the same result.

**2. The same request switches to adaptive thinking. Now what?**
It works, unless the model doesn't support forced tool use, in which case forcing is rejected on every request. The response begins with the call and holds no thinking block.

**3. Which values are accepted under both adaptive and extended thinking?**
`auto` and `none`.

**4. Claude should reason before it calls a booking tool, and the input must have a fixed shape. How?**
Set `auto` and state in the prompt when to call the tool. Strict tool use or structured outputs guarantee the shape of the input or the answer.

**5. Which thinking type always appears ahead of the first call?**
Extended thinking. Adaptive thinking appears there when the request calls for it.

**6. Which type needs a beta to appear after a tool result?**
Extended thinking again. Adaptive thinking follows a result when the result calls for it, on every model that has adaptive thinking.

**7. How do `"between_tools"` and `"disabled"` differ?**
`"between_tools"` gives no reasoning before the first call or after a result, but after a result progress updates come back with text. `"disabled"` gives no thinking at either point.